`traceparent`, `tracestate` and `baggage` are `_meta` metadata keys that the Model Context Protocol (MCP) 2026-07-28 reserves for OpenTelemetry trace context propagation, as an exception to its key prefix requirement. When present, their values MUST follow the W3C Trace Context and W3C Baggage formats respectively. The exception keeps compatibility with existing implementations and with the OpenTelemetry semantic conventions for MCP. A non-normative example:

```json
"_meta": {
  "io.modelcontextprotocol/protocolVersion": "2026-07-28",
  "io.modelcontextprotocol/clientCapabilities": {},
  "traceparent": "00-0af7651916cd43dd8448eb211c80319c-00f067aa0ba902b7-01"
}
```